GPAI (general-purpose AI) is defined in the ai-governance-legal plugin's `/ai-inventory` skill, for EU AI Act purposes, as a "model trained on broad data at scale, designed for generality, capable of competently performing a wide range of distinct tasks." The skill defines GPAI with systemic risk as a model with cumulative compute above 10^25 FLOPs, or one designated by the Commission. Both definitions carry the tag `[verify against current AI Act text — Article 51 and surrounding]`.